For a table that runs from the first day of a week to the last, with each day's biggest workspace at the top of that day, the beta Usage and Cost Analytics API on Claude Platform needs three settings besides the grouping. `time_bucket_width=1d` creates the daily buckets, `order_by=time` returns them in sequence, and `order=asc` begins at the oldest. Drop `order=asc` and the latest day comes first instead.

```text
GET /v1/organizations/analytics/usage?starting_at=2026-09-01T00:00:00Z&ending_at=2026-09-08T00:00:00Z&group_by[]=workspace_id&time_bucket_width=1d&order_by=time&order=asc
```